`Anthropic::BedrockClient` is the class in the Anthropic Ruby SDK for calling Claude on Amazon Bedrock's `bedrock-runtime` endpoint. It loads with `require "anthropic"`, can be constructed with no arguments, and exposes `messages.create`, which takes `model`, `max_tokens` and `messages`.

```ruby
require "anthropic"

client = Anthropic::BedrockClient.new

message = client.messages.create(
  model: "global.anthropic.claude-opus-4-6-v1",
  max_tokens: 256,
  messages: [{role: "user", content: "Hello, world"}]
)

puts message.content.first.text
```

The final line prints the text of the first content block. For models numbered 4.6 or lower, such as Claude Opus 4.6 here, install the last major SDK version before API version `2026-10-21`.